**Checking my understanding of the Chief of Staff Agent in Anthropic's claude-cookbooks: when someone types the budget slash command, the main agent expands it before handing any work off. Is that the order?**

That is the order in the expected communication flow. The sequence diagram in the example's `flow_diagram.md` illustrates it with this user command:

```
/budget-impact hiring 5 engineers
```

The Chief of Staff receives the command and first expands the slash command itself, a step labeled "Expand slash command". Delegation comes next: the Chief of Staff passes the financial analysis to the Task tool ("Delegate financial analysis"). The Task tool then asks the Financial Analyst subagent to analyze the hiring impact ("Analyze hiring impact").